An e-commerce team writes product descriptions in three ways besides live Messages API calls: overnight bulk jobs, uploaded supplier files, and prompt experiments in the browser. The developer assumes the record of Anthropic staff views spans all of them.

It does not. Access Transparency writes an `anthropic_access` event to the Compliance API Activity Feed when Anthropic personnel view covered content, and these three surfaces are not covered:

- The Message Batches API on `api.anthropic.com`
- The Files API on `api.anthropic.com`
- The Playground in the Claude Console

For the two APIs the exclusion matches zero data retention (ZDR), which does not cover them either. The live Messages API prompts and responses are covered content, subject to the same ZDR feature eligibility. An empty feed therefore tells the developer nothing about batch jobs, Files API content or Playground sessions.